`TelemetryDestinationWorkspaces` is the Claude API type that states which of an organization's workspaces a telemetry destination covers. A telemetry destination is an OpenTelemetry destination registered for the organization. The type is a union of three variants, one named for all workspaces, one for inclusion and one for exclusion:

```
TelemetryDestinationWorkspaces =
  TelemetryDestinationWorkspacesAll
  or TelemetryDestinationWorkspacesInclude
  or TelemetryDestinationWorkspacesExclude
```

A value of this type is always one of those three.